Halfway through a run, Fatima notices that the agent researching suppliers for her furniture shop is heading in the wrong direction. She wants to redirect or stop it, and she wants to see what it does next as it happens.

Claude Managed Agents handles this through events. As mapped by the launch-your-agent skill, events cover kickoff, steering, interrupts and confirmations, and they are sent to a session with:

```
POST /sessions/:id/events
```

Here `:id` is the session's ID. Activity is watched through an SSE stream, and the skill's build kit covers events in `kickoff.json` and the watch section of `LAUNCH.md`.

Fatima will not find a live feed on `agent-overview.html`, the skill's overview page. Events have no card there, because the skill leaves the live view in the Console.